**Our Java service on Claude Opus 4.5 writes the first words of Claude's answer as an assistant turn, and another call uses `output_format`. Does either survive on Claude Opus 5.6?**

Neither does. Supplying the start of the reply is called prefill, and Claude Opus 5.6 rejects it, so remove prefilled assistant turns. Replace `output_format` with `output_config.format`, which is `outputConfig.format` in Java and PHP, `output_config.format_` in Ruby, and `OutputConfig.Format` in C# and Go.

While you're in that code, handle these changes too, which apply from both Claude Opus 4.5 and Claude Opus 4.1:

- Remove sampling parameters and the `disabled` thinking type.
- Replace thinking budgets with an effort level.
- Change forced tool use to `auto`.
- Move computer use to the toolset, and update your agent loop.